**snapchat-ads-creative-direction**

snapchat-ads-creative-direction is a skill in Snapchat Ads – Automations.app, a plugin listed in the Claude marketplace on claude.com. It can either draft or review material for mobile-first ads. That material includes Snapchat Ads creative, hooks, scripts and format choices. The skill is one of 12 that the plugin offers for Snapchat Ads.